**Getting command-line flags into a Claude Code workflow run**

When Claude Code runs in a GitHub workflow, nobody is typing a `claude` command, so its command-line flags need another way in. The Claude Code GitHub Action (`anthropics/claude-code-action`) takes them as a single string in an input named `claude_args`. Any argument that the Claude Code CLI understands is allowed there, not only the common ones such as a turn limit or a model choice.

```yaml
with:
  claude_args: "--debug"
```